# Four misconceptions about Claude API Workload Identity Federation

Workload Identity Federation lets a workload trade a JWT from its identity provider for a short-lived Anthropic access token. A federation issuer registers the provider, and a federation rule (`fdrl_...`) maps matching JWTs to a service account. These four beliefs about the setup are wrong.

**"Anthropic finds whichever rule fits my JWT."** Rules are evaluated by ID, and no implicit search takes place. The client names one rule in the exchange request, and Anthropic checks the JWT against that rule's match criteria.

**"An audience check is enough, and any one matcher passing will do."** A rule needs at least one of `subject_prefix`, `claims` or `condition`, so an exact `audience` cannot stand alone. Matchers can be combined freely, and every configured one has to pass. A JWT with the right subject but the wrong audience is not accepted by a rule that checks both.

**"A rule enabled for all workspaces gives me a token for all workspaces."** A federated token is always scoped to a single workspace. When the rule is enabled for just one, the token gets that one. When it is enabled for several or for all, the exchange request has to set `workspace_id` to one of them, and the exchange fails otherwise. It also fails when the service account is not a member of the token's workspace.

**"An internal hostname can never be an issuer URL."** The network requirements (`https`, port 443, a public DNS hostname resolving to public IP addresses, no IP literals) apply to issuer and JWKS URLs that Anthropic fetches. In the `explicit_url` and `inline` JWKS modes, `issuer_url` is only compared as a string and may reference an internal hostname.